`api.anthropic.com` plus an API key is a setup outside both Claude Models on Google Cloud offerings. Those calls can be moved to Claude Models on Google Cloud (Anthropic managed), following the steps for moving from an existing Anthropic organization. A project already on one Google Cloud offering can also move to the other, from Anthropic managed to Google managed or the reverse, using the steps written for its destination.